"Learn to work agentically" is a part of the Claude Academy course AI Fluency for Scientists (beta). It contrasts two modes: in a chat you direct every step, so the AI saves you time only while you are there, whereas working agentically means handing over a whole workflow and knowing whether to trust the result. Learners finish with a tested skill that does part of their work the way they would, and an agent that reports on their field every week.